Jumping between log files at random has cost a wind-farm operator's developer an afternoon. The Claude agent that reads turbine maintenance records can't reach its internal server, and the cause is unclear.

A request through MCP tunnels on Claude Platform (research preview) can fail at one of three layers. Diagnose them in this order:

1. The outbound connection to the tunnel edge.
2. The inner TLS from Anthropic to your proxy.
3. Routing and IP validation toward the upstream MCP server.

Here the first two check out, and the proxy logs `IP validation failed: <ip> is not a private address`. The upstream MCP server resolves outside RFC1918, the private ranges `10.0.0.0/8`, `172.16.0.0/12` and `192.168.0.0/16`. If the address is legitimate, add the narrowest covering CIDR to `upstream.allowed_ips`. That setting replaces the default, so include the private ranges other upstreams use, and avoid `0.0.0.0/0` outside local testing, since it disables SSRF protection.